`first_id` is the opaque cursor for the start of the current result set returned by `GET /v1/compliance/apps/chats` in the Claude Compliance API. Passing it as `before_id` on the next request pages backwards. This works only for per-user queries, meaning requests that set `user_ids[]`. An org-wide query, which omits `user_ids[]`, does not accept `before_id` at all.